A typed parser at an elevator maintenance company crashes on some failed attempts to label Claude projects by service district, because it treats every error field as required.

The Admin API for project tags on Claude Platform (beta, header `ce-project-tags-2026-10-09`) uses the standard error shape: a top-level `type` of `error`, an `error` object holding `type` and `message`, and a `request_id`.

```json
{
  "type": "error",
  "error": {
    "type": "invalid_request_error",
    "message": "tags: every key must name a tag key defined in claude.ai's settings",
    "details": {
      "error_code": "unknown_tag_key"
    }
  },
  "request_id": "req_018EeWyXxfu5pfWkrYcMdjWG"
}
```

The `details` object should be optional in the parser. Many `400` and `403` errors carry it, and `error.details.error_code` names the problem. Most other errors, including `404` errors, omit `details` entirely, so the parser needs a path that works from the HTTP status when no code is present.